**Is `max_tokens` a budget shared by all attempts, and can a backup model drop to another service tier?**

No on both. In the Claude API's server-side fallback beta, `max_tokens` caps only the output of its own attempt. A stream that includes text from a refused attempt and then the fallback model's answer can total more than that number. The tier stays constant: all attempts use the request's `service_tier`.

A related case involves Resumable Messages. A request that resumes after `max_tokens` or after the server timeout gets no fallback, even with `fallbacks` set. Otherwise, when a fallback model does take over, it begins the interrupted text again instead of continuing from the cut.